A QA tester at a small agency opens the team's inventory widget directly in a browser tab to check its layout, and the typography falls apart. Inside Claude the same widget looks fine. The widget is an MCP App, a UI that Claude shows in a sandboxed iframe, and its CSS relies entirely on the style variables that Claude supplies.

Those host style variables, such as `--font-sans` and `--color-text-primary`, arrive from the host when the app connects. A standalone tab has no host to send them. For that reason an MCP App's CSS should supply a fallback value when it references Claude's variables, so the widget remains readable outside a host. The fallback goes after the comma in `var()`:

```css
body {
  font-family: var(--font-sans, system-ui, sans-serif);
  color: var(--color-text-primary, light-dark(#141413, #faf9f5));
}
```

With that rule, the tester's tab uses a system font and a legible text color, while Claude's values apply inside a conversation.